**Admin API as the fallback for Connect storage**

The Admin API takes over when the Claude Console can't tie an Enterprise Frontier Safeguards (EFS) bucket to a customer. The sign is that the **Connect storage** dialog box shows no checkbox labeled **Use this storage destination exclusively for one of your customers**. Cancel the dialog box. Then call `POST /v1/organizations/external_storage` with `user_profile_id` set to the customer's user profile ID, an ID such as `uprof_011CZkZCu8hGbp5mYRQgUmz9`.